In a Create Deployment response (Managed Agents beta, Claude API), the `schedule` object repeats the request's `expression`, `timezone` and `type` and adds two computed fields, `last_run_at` and `upcoming_runs_at`. The example gives those timestamps in UTC, although the schedule is set in `America/Los_Angeles`:

```json
"schedule": {
  "expression": "0 9 * * 1-5",
  "timezone": "America/Los_Angeles",
  "type": "cron",
  "last_run_at": "2026-03-16T16:00:09Z",
  "upcoming_runs_at": [
    "2026-03-17T16:00:00Z",
    "2026-03-18T16:00:00Z"
  ]
}
```